**Sorting my preserved-thinking bugs by dropped reasoning, biggest first. Good enough? Claude Sonnet 5.5.**

That is the second sort key. In a preserved-thinking migration on the Claude API, each cause (an edit to already-sent history that invalidates later `thinking` blocks) is ranked by its severity tier first. The amount of reasoning lost only orders causes that share a tier. Suppose you found a mid-conversation tool set change and a per-turn reminder that is injected and then stripped. Both are Tier 2 (fixable), so reasoning lost decides their order. Rolling truncation is Tier 3 (recurring) and is ranked with its own tier, whatever its total. The tier carries information that a raw total hides: Tiers 0-2 are one-time fixes, while Tiers 3-4 recur on every conversation that reaches them.